A sales enablement manager at a software company has a quoting add-on for Claude that only the sales group needs. She asks the administrator to check who it is currently set up for and then aim it at that group.

In the Claude API, an organization-owned Plugin has installation settings, which say which members it is for. Three calls manage them:

```
GET    /v1/organizations/plugins/{plugin_id}/installation_settings
POST   /v1/organizations/plugins/{plugin_id}/installation_settings/{target}
DELETE /v1/organizations/plugins/{plugin_id}/installation_settings/{target}
```

`GET` lists the settings, most recently created first. `POST` sets or changes a setting, and `DELETE` removes the Plugin's own setting. Both of those act either on the whole organization or on one RBAC Group. The administrator would list the settings first, then use `POST` to set one for the sales RBAC Group.